# Decision guide: the tag result looks wrong

This guide covers tag filters and tag groupings in Claude Platform's Usage and Cost Analytics API, which is in beta and uses the header `analytics-usage-cost-2026-08-24`. A project tag is a key and value on a project. Chat and session tags are reported through `tags.claude_apps`. Pick the branch that matches the response.

**Did a project tag filter return nothing?** Compare the capitalization of the value in the filter with the tag's value. Values are case-sensitive, so `Finance` and `finance` are different values. If the case is right, look at the tag key: a value on a key that your organization hasn't created matches nothing.

**Did a project tag filter return everything?** Suspect the tag key again. An empty entry on a key that your organization hasn't created matches all usage. An uncreated key therefore yields no rows with a value and all usage with an empty entry.

**Is `tags.claude_apps` `null` on every row?** Make three checks:

1. The request groups by `tags.claude_apps[<key>]`.
2. Your code reads the value from `claude_apps`, spelling the tag key as it's stored.
3. The tag is allowed on chats and sessions.

**Does a `tags.claude_apps` value begin with `anthropic:unknown`?** A member's Claude app sent a value that matches none of the tag's values. Send a follow-up request that filters by the text shown in the row and groups by `actor` instead of the tag. The result shows who to ask for the right value.